A family-run catering business qualifies for a contract to feed three school districts and meets every mandatory requirement. The owner's daughter, who runs the kitchen, asks whether they could really serve that many sites if they won.

Her question is the fourth check in the go/no-go reference of the grant-rfp-writer skill, part of Anthropic's Small Business plugin: capacity to deliver. It asks whether an award, once won, can actually be delivered, and looks at staff availability, cash flow through a reimbursement-based award, the reporting burden against admin capacity, and geographic reach.

The reference holds that winning something the organization cannot deliver is worse than losing it. A failed delivery damages past performance, which it calls the asset that wins everything after it, and for a small organization one bad performance record closes a lot of doors.